Reviewing a pull request, an iOS engineer sees a colleague wire Zoom's chat page to native code, and he wants to confirm the exact names where the page and the app are supposed to meet.

The Zoom plugin's virtual-agent skill, in anthropics/knowledge-work-plugins, carries a samples validation that confirms the bridge contract used by Zoom's Virtual Agent Android and iOS samples. A bridge contract is the agreed set of names through which web JavaScript and native code connect. It consists of two handlers under one object:

```
window.zoomCampaignSdk.native.exitHandler
window.zoomCampaignSdk.native.commonHandler
```

The engineer can compare the colleague's code with these two paths character by character. The same validation says the samples wait for the `zoomCampaignSdk:ready` event before registering the native bridge, so the timing belongs in the review too.